Right after a chart upgrade on GKE, Olumide finds that the component handling his agent sandboxes no longer starts. His settings file still pins the images from his original install.

That install was release 0.1.0 of the self-hosted sandboxes for Claude Managed Agents. Its dispatcher, which runs as the `cma-dispatcher` deployment, uses the `v1alpha1` version of the Agent Sandbox API alone. With `platform: gke`, the 0.1.0 dispatcher image stops under a newer `cma-sandboxes` Helm chart unless `gke.sandboxAPIVersion` is `v1alpha1`.

Chart and images therefore move together. Olumide replaces the two pinned digests with the newer release's, or changes `image.tag` if that is what he set, and applies the edit in the same upgrade:

```sh
helm upgrade cma oci://us-docker.pkg.dev/anthropic-public-registry/sandboxes/charts/cma-sandboxes --version <newer version> --namespace cma -f cma-values.yaml --wait
```